Removing the Claude Code managed settings stored for a role-based access control (RBAC) group takes an HTTP DELETE on /v1/organizations/claude_code/managed_settings/rbac_groups/{rbac_group_id}. The response has its own type, `*anthropic.BetaDeletedClaudeCodeRBACGroupManagedSettings`, rather than the `*anthropic.BetaClaudeCodeRBACGroupManagedSettings` that `Get` and `Set` return for the same path. Go developers using the Anthropic Go SDK make this beta request with `RBACGroups.Delete` under `client.Beta.Organization.ClaudeCode.ManagedSettings`.

```go
// body: anthropic.BetaOrganizationClaudeCodeManagedSettingRBACGroupDeleteParams
deleted, err := client.Beta.Organization.ClaudeCode.ManagedSettings.RBACGroups.Delete(ctx, rbacGroupID, body)
```